**Parquet files keep appearing under `inventory/` in our EFS bucket. What are they, and how is the bucket configured overall?**

Those are daily S3 Inventory reports. The Enterprise Frontier Safeguards (EFS) CloudFormation template inventories all object versions under `slab/` and `media/` into `inventory`, and those under `safeguards-data/slab/` and `safeguards-data/media/` into `safeguards-data/inventory`, all in the same bucket. The reports expire after 14 days.

The bucket has versioning enabled, blocks all public access and carries the tag `anthropic-efs-template-version` with the value "2". Default encryption is `aws:kms` with a bucket key enabled. The KMS key is `SYMMETRIC_DEFAULT`, has rotation turned on, and is administered by your AWS account's root.